# Lab Exercise: One Question, One Answer with the Anthropic Go SDK

**Goal.** Send a single prompt to Claude Opus 5.6 from a Go program and print the text that comes back. The Anthropic Go SDK is the library through which Go applications reach the Claude API. Its design rests on context-based cancellation and functional options.

**Prerequisite.** Your toolchain must be Go 1.25 or later.

**Task 1.** Add the library to your module:

```bash
go get github.com/anthropics/anthropic-sdk-go/v2
```

The import path ends in `/v2`, while the package name used in code is `anthropic`.

**Task 2.** Set `ANTHROPIC_API_KEY` in your environment, then build and run this program:

```go
package main

import (
	"context"
	"fmt"

	"github.com/anthropics/anthropic-sdk-go/v2"
)

func main() {
	client := anthropic.NewClient()
	message, err := client.Messages.New(context.TODO(), anthropic.MessageNewParams{
		Model:     anthropic.ModelClaudeOpus5_6,
		MaxTokens: 1024,
		Messages: []anthropic.MessageParam{
			anthropic.NewUserMessage(anthropic.NewTextBlock("What is a quaternion?")),
		},
	})
	if err != nil {
		panic(err.Error())
	}
	for _, block := range message.Content {
		if textBlock, ok := block.AsAny().(anthropic.TextBlock); ok {
			fmt.Println(textBlock.Text)
		}
	}
}
```

**Task 3.** Point out three things in the code. The context is the first argument to `client.Messages.New`. The error is tested before the reply is touched. The reply arrives as content blocks in `message.Content`, and a block is printed only when its type assertion to `anthropic.TextBlock` succeeds.

**Task 4.** Find out what kind of credential you hold. API keys are one authentication option, and Workload Identity Federation is another. When the key is a personal or service account key scoped to the organization, the request must carry the workspace ID in the `anthropic-workspace-id` header. The Go SDK has a per-request option for setting it.